Craft.io, according to its Claude marketplace listing, supplies Claude with persistent, structured context about a user's product. That context has three named parts: work items, customer feedback and strategic OKRs (objectives and key results). The listing says the purpose is to let Claude reason about the product "from high-level strategy down to granular execution, across every conversation." Craft.io itself is a product management platform.